To make the plugins kept in a Git repository show up next to the others on the Claude plugins page (claude.ai/customize/plugins), give Claude the repository's address. That can be a full URL like `https://github.com/your-org/your-plugins` or, for GitHub, the short `owner/repo` form. Such a repository is called a plugin marketplace, and the option that accepts the address is Add > Add marketplace. Be sure the repository is trustworthy first, because the validation and security scan that Anthropic runs on directory plugins don't extend to ones added this way.